**Image formats an MCP client must render for icons**

PNG (`image/png`) and JPEG (`image/jpeg`, also `image/jpg`) are the MIME types that a Model Context Protocol (MCP) client MUST handle if it renders icons under schema version 2026-07-28. Two more are at the SHOULD level: WebP (`image/webp`) and SVG (`image/svg+xml`), which scales but calls for security precautions. These requirements apply to the sized `Icon` objects that an implementation may offer for display in a UI, through the optional `icons` array of the `Implementation` interface.